For day-to-day requests, a private Slack channel shared with Claude can hold separate threads for separate asks. In one such channel at Anthropic, Claude posts a progress checklist and updates it as it works in the background, reading pasted or attached material and searching public documentation and the workspace. Access is limited on purpose to granted channels and documents, and Claude says so when something is out of reach. According to Anthropic's August 2026 article, this is how Hema Thanki of product marketing uses Claude Tag.